The gap between "here are all the skills other lawyers have built" and "here's the set that matches your work" depends on how specific a user's setup answers are. Vague answers lead to a starter pack that could be useful but is not tied to their practice. The reason is that both the starter-pack recommendation and the auto-updater's filtering draw on one profile, the one written by the cold-start interview of `legal-builder-hub` in Anthropic's claude-for-legal repository.